`client.organization` was the SDK namespace for the out-of-beta Claude Admin API methods from September 30, 2026, and `ant organization` was its command-line equivalent. They shipped in Python SDK 1.10.0, TypeScript SDK 0.130.0, C# SDK 12.52.0, Go SDK 1.77.0, Java SDK 2.67.0, PHP SDK 0.53.0, Ruby SDK 1.75.0, and `ant` CLI 1.37.0. The beta names were not removed: these releases also kept `client.beta.organization` and `ant beta:organization`.